**Missing or inaccessible file IDs on the Claude API**

Two situations produce the same Files API failure: asking for a `file_id` that doesn't exist, and asking for one that you lack access to. Both come back with HTTP status 404. The JSON response includes a `request_id` and `"type": "error"`, and its `error` object holds a message naming the file. That object's type is `not_found_error`, as in this excerpt:

```json
"error": {
  "type": "not_found_error",
  "message": "File `file_011CNha8iCJcU1wXNR6q4V8w` not found."
}
```